A developer who hands a large, multi-step job to a background agent wants the turn to end only once the job is done. Spelling out the method in detail is usually unnecessary when the model is Claude Fable 5.1, which sustains very long tasks with little direction on how to proceed, especially given a clear goal. What complex asynchronous workloads on Claude Fable 5.1 do benefit from is a prompt nudge against stopping early.